**Compatible destinations for Claude Cowork's OpenTelemetry output**

Claude Cowork's OpenTelemetry (OTel) output, available on Team and Enterprise plans, works with any standard OTel collector. Common destinations fall into four groups:

- SIEM platforms include Splunk and Cribl.
- Log aggregation systems include Elasticsearch and Loki.
- Columnar stores include ClickHouse.
- Observability platforms include Honeycomb and Datadog.

Events are not limited to one target. Configuring the collector accordingly routes them to multiple destinations at once.